A podcast producer's in-house developer, Ravi, has a server that cuts short sound clips. So far he has pasted the encoded bytes into a text message and hoped the other side would guess what they were.

Under the Model Context Protocol (MCP) schema, version 2026-07-28, sound has its own content type, `AudioContent`, which represents audio provided to or from an LLM. Three fields are required: `type` set to `"audio"`, `data` holding the base64-encoded audio, and `mimeType` naming the format. Ravi may also add `annotations` (optional hints for the client) and `_meta`, but neither is needed.

```json
{
  "type": "audio",
  "data": "UklGRiQAAABXQVZFZm10IBAAAAABAAEARKwAAIhYAQACABAAZGF0YQAAAAA=",
  "mimeType": "audio/wav"
}
```

Different providers may support different audio types, so a correctly formed block is not a promise that every provider accepts that format.